**I stitched the first half and the resumed half together, and now my article's opening appears twice. What went wrong?**

The stitching caused it. With Resumable Messages, a beta feature of the Claude API, a block that completes in a resuming request arrives whole in `content`, with its output from every request of the turn. If the text paused at "An ind", the finished text block already begins with those characters, so prepending them duplicates the start. Remove the joining code and use the completed block as it comes. For a live display, note that the resumed stream sends the incomplete block again from its start and marks that output with `replayed: true`. Skip it on screen only.